An IT lead at an architecture firm manages Claude Desktop on staff computers. Quick chats lose their value fast, while longer project work stays useful, so she wants each kind of session kept for a different number of days.

Claude Desktop v1.52386.0 (2026-09-10) added three integer keys to managed configuration, one retention period for each kind of session:

- `chatSessionRetentionDays`: Chat retention period
- `coworkSessionRetentionDays`: Cowork retention period
- `codeSessionRetentionDays`: Code retention period

Those are the MDM (device management) names, deployed through a plist or the registry. In a local configuration file or bootstrap remote configuration, the same settings sit under `sessionRetention` as `chatDays`, `coworkDays` and `codeDays`. The numbers below are her example choices, not defaults:

```json
{
  "sessionRetention": {
    "chatDays": 30,
    "coworkDays": 180,
    "codeDays": 90
  }
}
```